**Talking to an agent while its tool calls are open (Claude Managed Agents, async tools, beta)**

Async tools are a beta feature of Claude Managed Agents, used with the beta header `managed-agents-2026-04-01`. In a session with async tools, the agent's scripts and tool calls can stay open for a long time. During that period the client, meaning your code that follows the session and answers its tool calls, can send messages, get reports, end work early or reconnect.

Messaging is the simplest of these tasks. The client sends a `user.message` event whenever it has something to say, and it has no need to wait for the session to go idle first. A message is accepted even at `requires_action`, although a few cases remain in which the API rejects one.

Acceptance doesn't fix when the answer comes. The agent can read the message and respond while its scripts are still running, or it can read the message at a later point. The reply might be held until a script gives output. A reply can also go missing: when the agent starts a script or a wait in the same response, its text might never reach the client as an `agent.message` event.

A message also has limited power over the calls themselves. Sending one neither allows nor denies a tool call. It closes no call and ends no script, with the exception of what happens after some stops. If a call waits for confirmation and the user types "go ahead", forwarding that text as a `user.message` leaves the call unconfirmed.